**We're wiring up incoming events for our Zoom Team Chat integration. What setting is used for checking webhook signatures, and where in Marketplace does it live?**

The setting is `ZOOM_SECRET_TOKEN`, an `.env` key used for event and webhook signature verification. In the Team Chat environment variable reference of the partner-built Zoom plugin, found in Anthropic's knowledge-work-plugins repository, its status is "Recommended". That differs from `ZOOM_CLIENT_ID` and `ZOOM_CLIENT_SECRET`, which are marked required. To get the value, go to Zoom Marketplace, open Event Subscriptions, and look for Secret Token. The reference also favors this method, saying to prefer secret-token signature verification over the legacy verification token.